A privacy officer learns that a new AI tool processes customers' personal data and that an assessment of the AI system is already under way. He asks whether that single document covers his side too.

It does not, according to the aia-generation skill in the ai-governance-legal plugin of Anthropic's claude-for-legal repository. An AI impact assessment (AIA) asks whether the system is designed and deployed responsibly. A PIA, the privacy counterpart, asks whether personal data is handled lawfully. The skill states that the AIA doesn't substitute for a PIA when personal data is involved, and that both should be run.

In that case Claude is told to flag running this command in parallel, if the privacy-legal plugin is installed:

```
/privacy-legal:pia-generation [system name]
```

The officer replaces `[system name]` with the name of the tool.